Greater severity and greater specificity can each make an adverse event "unexpected" even when a related event is already listed. Where an Investigator's Brochure or package insert mentions only hepatitis or elevated hepatic enzymes, hepatic necrosis qualifies on severity. Where it lists only cerebral vascular accidents, cerebral vasculitis and cerebral thromboembolism qualify on specificity. These two illustrations come from heading 8.3.3.3 (Expectedness) of FDA-Clinical-Protocol-Template.md, in the clinical-trial-protocol skill of Anthropic's anthropics/healthcare repository.